An internal tools developer built a page of the connectors that employees can't ask for in claude.ai, and one row shows an identifier with no title, summary or link. The data comes from the List Connector Request Blocks endpoint, `GET /v1/organizations/connector_request_blocks`, in the beta Connectors API for Claude Enterprise organizations. Each block's `directory_connector` object describes the blocked connector through `type` (always `directory_connector`), `id`, `name`, `description`, `directory_url` and `url`. When the connector directory does not show the listing to the organization, only `id` is set, which would produce exactly such a row. Her page should therefore not count on the descriptive fields and can display `id` when nothing else is available. Requests to the endpoint need the header `anthropic-beta: ce-connectors-2026-09-16`.